A small lab runs a literature-review agent on self-hosted Claude Managed Agents with Docker Compose. Its developer never capped memory and assumes that sessions can therefore grow freely, yet the longest ones end.

By default the `cma-server` container has no memory limit, and that yields an event read limit of 512 MiB. This limit is the most bytes of one thread's events that the server reads into memory, and a turn that reads a larger thread ends the session.

To lift it, the developer edits `docker-compose.yml` and gives the `cma-server` service a memory limit of at least 6 GiB. After sessions go idle and their sandboxes stop, the developer recreates the container and checks it:

```bash
docker compose up -d --force-recreate cma-server
docker compose ps cma-server
```

The second command should show `healthy`.